**`path_patterns` example in Claude Tag Bundle Domains**

`path_patterns` holds RE2 regular expressions for the paths that a Bundle Domain, a network rule of a Claude Tag Bundle, covers. Anthropic's example response for the beta Claude API endpoint Create Bundle Domain shows one pattern:

```json
"path_patterns": ["^/docs(/|$)"]
```

The `^` anchors it at the start of the path, so it matches `/docs` and any path beginning with `/docs/`. The anchor matters because a pattern can match anywhere in the path. Null, the default for this field, covers every path.